**`applyFlagSettings(settings)`**

`applyFlagSettings(settings)` is a method on `Query`, the object that `query()` returns in the TypeScript Agent SDK. It merges settings into the session's flag settings layer at runtime and is available only in streaming input mode. Any `Settings` key may be given its value or `null`. The `effortLevel` key has its own set of values: `'low'`, `'medium'`, `'high'`, `'xhigh'`, `'max'` or `null`.

```typescript
applyFlagSettings(settings: {
  [K in keyof Settings]?: K extends 'effortLevel'
    ? 'low' | 'medium' | 'high' | 'xhigh' | 'max' | null
    : Settings[K] | null;
}): Promise<void>;
```